**Q: How does Claude's MCP tunnel know which internal server a hostname like `echo.<my domain>` should go to?**

The `routes` block in the proxy's config file decides that. In the Docker Compose quickstart for MCP tunnels on Claude Platform (research preview), the file is `config/mcp-proxy.yaml`, written from the shell so that `${TUNNEL_DOMAIN}` is filled in with your tunnel's domain:

```bash
cat > config/mcp-proxy.yaml <<EOF
listen_addr: ":8080"
tunnel_domain: ${TUNNEL_DOMAIN}
tls:
  cert_file: /data/tls.crt
  key_file: /data/tls.key
routes:
  echo: http://hello-mcp:9000
EOF
```

The entry `echo: http://hello-mcp:9000` sends the `echo` subdomain to the sample MCP server on port 9000. Of the remaining settings, `listen_addr` puts the proxy on port 8080, and the two `tls` keys point to its server certificate and private key.